`client_id` carries your app's client ID in Sign in with Claude, a beta feature of Claude Platform that lets users log in to your application with Claude. The value exists only after you set up a sign-in app, which is the first task before writing any code. Once the OAuth app is registered, copy the ID from platform.claude.com into your back end. Anthropic's Python example stores a sample value in a constant and later places it in the authorization URL as `client_id`:

```python
# Copy from platform.claude.com after you register your OAuth app.
CLIENT_ID = "clid_01ABcDeFgHiJkLmNoPqRsTuV"
```